`post-session`, the session-end hook of a Claude Code self-hosted runner, runs after release when the session is waiting for the user to answer a prompt, such as a permission prompt. On v2.1.236 or later, the runner gives up such a session first and starts the hook second. A user message sent in the meantime can therefore resume the session on a different runner while the hook is still working. Runners before v2.1.236 released first and ran the hook afterward for idle sessions and startup timeouts too. Self-hosted environments are in public beta on Team and Enterprise plans.